A stopped tunnel stack on Kubernetes may still have pieces that can run, and they're dealt with ahead of credential deletion in a Claude Enterprise MCP tunnel compromise. If you applied manifests with `kubectl apply`, the resources in them come out of the cluster. If an Argo CD Application has no role in the replacement tunnel, it gets deleted, since its automated sync would restore the Deployment. The step that covers both cases is **Handle what can still run**.